Sofia, a marketing manager, starts a group DM with two designers and asks Claude to pull campaign files from S3. The same request works in her team's channel, but here AWS refuses the sign-in.

Her company's Claude Tag AWS role has a trust policy that lists exact subjects. A subject identifies one agent, Claude's identity in a given Slack channel, and such a policy refuses each new agent until its subject is added. Each group DM gets its own agent. So does each direct message from a member without a Claude account, and so does a new channel, except in cases such as a public channel shared across workspaces in an Enterprise Grid.

If the group DM should have access, whoever manages the role adds its full subject under `StringEquals` on `identity.anthropic.com/agents:sub`, after checking that it starts with the organization's **Subject prefix**.